A listing with the current time and a nonzero size is the expected result of saving a new connect token for a Claude Enterprise MCP tunnel on Docker Compose. The token comes from an Owner on the correct tunnel's page during an ID fix, and added hosts postpone this until the deployment stage. In the install's deployment directory, this command prompts for the token, writes it and lists the file:

```bash
(
  sudo -v && printf 'Connect token: ' && read -rs TOKEN; echo
  [ -n "$TOKEN" ] && printf %s "$TOKEN" |
    sudo install -m 0400 -o 65532 -g 65532 /dev/stdin data/connect-token &&
    sudo ls -l data/connect-token
)
```

The file written and listed is `data/connect-token`.